## claude.ai login or `CLAUDE_CODE_OAUTH_TOKEN` on a managed computer

A claude.ai login or `CLAUDE_CODE_OAUTH_TOKEN` stops telemetry on a computer whose managed settings name the organization. A Claude Code session there that doesn't use the Enterprise Admin Console connection, and can use that login or token for model requests, sends nothing to the organization's OpenTelemetry collector. A collector named in the computer's managed settings gets nothing from it either. In Claude Code 2.1.331 to 2.1.333, such a session did send to the organization's collector. A session using a cloud provider that the developer set up, or a saved Claude Console key, does send.